`/scroll-speed` lets you adjust how fast the mouse wheel scrolls in Claude Code, and it does so interactively. Two limits apply. The command is available only when Claude Code is using fullscreen rendering, and it is not available in the JetBrains IDE terminal.

```text
/scroll-speed
```